**Case Study: Planning Cuts for a Long-Running Claude API Agent Loop**

A team's agent called the Claude API in a long tool loop, and bulky tool results piled up in its context. They ran `/claude-api cost-optimize` and settled on four levers (individual cost-reducing changes): prompt caching, pruning old tool results from the conversation history, lower `effort`, and a cheaper model tier. The project had no eval, that is, no test of output quality.

**Sizing.** Before any lever received a savings estimate, two Anthropic pages had to be fetched: the platform guide "Optimizing for cost and intelligence" and the Pricing page. One engineer offered per-model rates from memory. They weren't used, because prices always come from the Pricing page.

**A third page.** The pruning lever edits history. Once any lever in a plan touches history, `system` or `tools`, Anthropic's Preserved thinking page becomes required reading. It governs which history edits are valid, and the client-side prune recipes in the cost guide and the cookbook don't account for it.

**Numbering.** The diffs were numbered in application order: free wins, then effort and budgets, then model changes. Free wins lower cost without lowering output quality.

1. Prompt caching (free win)
2. History pruning (free win, loop hygiene)
3. Lower `effort` (tradeoff)
4. Cheaper model tier (tradeoff)

**What was held back.** Diffs 3 and 4 exchange cost for intelligence, and no eval existed to show what they would cost in quality. Neither was applied. Each went into the report as a proposal listing its expected savings and its published quality cost, which is also how a lever is treated when the user hasn't approved its measurement runs.